**Delete, disable or remove from the repository: choosing how to retire a Plugin**

A Claude Enterprise administrator who wants a Plugin out of use has three routes to consider. The Plugins API discussed here serves Claude Enterprise organizations only; Claude Platform (Claude Console) organizations and those with HIPAA readiness enabled do not have it.

**Might the organization want the Plugin back?** If the Plugin is organization-owned and the answer is yes or maybe, do not delete it. Set its organization-wide installation setting to `not_available`, which takes it out of use reversibly. Look at group settings as well. A group setting overrides the organization-wide one for that group's members, so remove or change any that exist.

**Is the Plugin synchronized from a repository?** Then the Delete Plugin endpoint is the wrong tool, and calling it returns HTTP 400. Such a Plugin is removed by removing it from the repository.

**Is it in a `manual` marketplace, and finished for good?** That is the case for `DELETE /v1/organizations/plugins/{plugin_id}`, the only kind of Plugin the endpoint deletes. The call is permanent and takes every version of the Plugin with it, just as deletion by an administrator in claude.ai does.

| Situation | Action |
|---|---|
| Organization-owned, may return | `not_available`, plus remove or change group settings |
| Synchronized from a repository | Remove it from the repository |
| In a `manual` marketplace, no longer wanted | Delete Plugin |

Before taking the last row, account for the side effects. Deleting an organization-owned Plugin also deletes its installation settings. Deleting a member-owned Plugin withdraws its shares and leaves its owner without it.